# Pre-merge checklist for Java code that streams from `BetaToolRunner`

Run through these items before merging a change that streams from the tool runner in the Claude Java SDK. The tool runner is a beta helper that executes tools when Claude asks for them and sends the follow-up requests. The reference shape is below, with `calculateSum` standing for a tool defined elsewhere.

```java
AnthropicClient client = AnthropicOkHttpClient.fromEnv();

BetaToolRunner runner = client.beta()
    .messages()
    .toolRunner(MessageCreateParams.builder()
        .model(Model.CLAUDE_OPUS_5_6)
        .maxTokens(1024)
        .addUserMessage("What is 15 + 27?")
        .addTool(calculateSum)
        .build());

for (StreamResponse<BetaRawMessageStreamEvent> stream : runner.streaming()) {
    try (stream) {
        stream.stream().forEach(event -> IO.println("event: " + event));
    }
}
```

- [ ] **The builder carries no stream setting.** Java turns streaming on after the runner exists, by calling `runner.streaming()`. A creation parameter is the Python (`stream=True`) and TypeScript (`stream: true`) approach. C# with `Streaming()` and Ruby with `each_streaming` work the way Java does.
- [ ] **The loop variable is typed `StreamResponse<BetaRawMessageStreamEvent>`.** One such object arrives for each turn.
- [ ] **Events are read through `stream.stream()`.** The first `stream` is the `StreamResponse` variable, and the method called on it supplies the events.
- [ ] **Every `StreamResponse` is closed after use.** Wrapping the body in `try (stream) { ... }` does the closing.
- [ ] **The `try` is inside the `for`.** Each pass of the loop brings a new `StreamResponse`, so each pass needs its own close.
- [ ] **Per-turn and per-event work sit at the right depth.** The `for` statement steps through turns, where a turn means one API call, and the `forEach` steps through that turn's events. Code meant to run once per API call belongs in the `for` body, outside the lambda.